**"Classification with Claude"**

"Classification with Claude" is one of the Capabilities guides in the Claude Cookbooks (GitHub repository anthropics/claude-cookbooks). It deals with using Claude for classification tasks, and especially with scenarios that have complex business rules and limited training data. The guide walks the reader through data preparation, prompt engineering with retrieval-augmented generation (RAG), testing, and evaluation.